A graduate student writing about how large companies adopt new developer tools wants to know who, inside a payments company, actually owns the job of getting an AI assistant to thousands of desks. Is it security, IT, or the product teams?

At Stripe, according to Anthropic's customer case study, it was the developer infrastructure team, led by Scott MacVicar, that ran the rollout of Claude Code. Stripe builds financial infrastructure for the internet and powers payments for millions of businesses worldwide. Its developer infrastructure team exists to give Stripe engineers the most productive experience of their careers through tooling and platform capabilities. In the Claude Code rollout, that meant MacVicar working with Anthropic on a deployable version, and his team distributing the tool and teaching engineers how to use it.